Aisha, a nurse weighing a job offer, has spent twenty minutes going over her situation with Claude between shifts. She now wants an actual appointment with a lawyer, and she would prefer not to open another website and explain everything again.

With the Rocket Lawyer plugin for Claude, she can schedule from where she is. Rocket Lawyer's marketplace listing says users can book time directly with its network of attorneys "without ever leaving the chat." This holds for both routes that the plugin offers: describing a legal question or situation to Claude and being matched with an attorney, or uploading a contract for Claude to flag what looks risky. Whether Aisha began by asking a question or by uploading her offer contract, booking happens in the same Claude conversation. She needs a Rocket Lawyer account, which is free to start.